Where should a growing conversation be summarized, on the server or in the client? Claude Platform gained an answer for each. Server-side summarization, aimed at effectively infinite conversations, launched in beta for Claude Opus 4.6 on February 5, 2026 as the compaction API. Automatic summarization in the client came earlier, on November 24, 2025, for Python SDK and TypeScript SDK code that uses `tool_runner`, under the name client-side compaction.